`ANTHROPIC_PROFILE` selects the federation profile that the `ant` CLI needs when a Claude Workload Identity Federation rule is enabled for all workspaces or more than one. That profile must set `workspace_id`. Such a rule is the only case where `ANTHROPIC_WORKSPACE_ID` is required, even though the `org:admin` endpoints ignore the binding. The CLI differs from the Anthropic SDK here: it passes the workspace into the token exchange only through a federation profile, and `--workspace-id` never gets there.